A line stating that the answer to Problem X is Y has no place among the construction notes used by the math-olympiad skill, and the instruction for such a line is to delete it. The reason given is the purpose of the notes: they hold construction techniques, not solutions, so specific problem answers are kept out. This rule governs `known_constructions.md`, the reference file titled "Construction Patterns" in the math-olympiad plugin of the GitHub repository anthropics/claude-plugins-official.